**How to Build the Top Deals Table in the funding-digest Skill**

The funding-digest skill, part of S&P Global's partner-built plugin in the anthropics/financial-services repository, places a compact deals table near the bottom of its single PowerPoint slide, built with `pptxgenjs`.

**1. Choose rows and columns.** Include the 4–6 most notable deals. The columns are Company, Type (Series X), Announced, Closed, Amount ($M), Pre-Money ($M), Post-Money ($M), Lead Investor and Deal Link. Announced and Closed must always be present and use `MMM DD` format, as in "Jan 15". Put "—" wherever a date is unavailable or a pre-money or post-money valuation is undisclosed.

**2. Construct each link.** The Deal Link cell shows a clickable "View →" that opens the deal in Capital IQ. The address ends with the `transaction_id` returned by the tool `get_rounds_of_funding_from_identifiers`.

**3. Attach the hyperlink.** In pptxgenjs, the link goes in the cell object's `options.hyperlink` property:

```javascript
{
  text: "View →",
  options: {
    hyperlink: {
      url: `https://www.capitaliq.spglobal.com/web/client?#offering/capitalOfferingProfile?id=${transactionId}`
    },
    color: "2B5797",
    fontSize: 9,
    fontFace: "Arial"
  }
}
```

**4. Center the table.** The skill forbids left-aligning it to the slide edge. Compute `x = (slideWidth - tableWidth) / 2` and pass the result to `slide.addTable`:

```javascript
const SLIDE_W = 13.33; // 16:9 slide width
const TABLE_W = 12.5;  // total table width (sum of all column widths)
const TABLE_X = (SLIDE_W - TABLE_W) / 2; // ≈ 0.42"

slide.addTable(tableRows, {
  x: TABLE_X,
  y: tableY,
  w: TABLE_W,
  colW: [1.8, 0.9, 0.9, 0.9, 1.0, 1.1, 1.2, 1.6, 0.7],
  // ... other options
});
```

A 12" table on the same 13.33" slide would get `x = 0.67`. The `colW` column widths may be adjusted, and every adjustment means recomputing `TABLE_X` as `(SLIDE_W - sum(colW)) / 2`.